Suppose a command-line tool should send Claude's extended thinking to standard error and the answer to standard output. With the Claude API's beta Rust SDK, the two arrive as different blocks in the response content, so the tool inspects each block in turn. Thinking is the `ContentBlock::Thinking` variant with the field `thinking`, and the answer is `ContentBlock::Text` with the field `text`. New variants may be introduced by the API, which makes the wildcard arm mandatory.

```rust
use anthropic::types::messages::ContentBlock;

for block in &message.content {
    match block {
        ContentBlock::Text(block) => println!("{}", block.text),
        ContentBlock::Thinking(block) => eprintln!("{}", block.thinking),
        _ => {}
    }
}
```